**Is document volume a reason to bring in Claude for legal review, or a reason to avoid it?**

It's a reason to bring it in. Wanting to review a high volume of documents efficiently and affordably is one of the key indicators that an LLM such as Claude fits legal summarization. Done by hand, large-scale review takes a long time and costs a lot. Claude can process and summarize vast amounts of legal material rapidly, which significantly cuts both the time and the cost of review. The gain is especially valuable where efficiency is crucial, and three tasks stand out: due diligence, contract analysis and litigation discovery.